An entry in `mcp.allowed_hostnames` comes in one of two shapes, and the shape determines which ports a self-hosted Claude Managed Agents server can use on that MCP host. A name alone, such as `tools.example.com`, covers all ports. A `host:port` entry, such as `tools.example.com:9000`, covers that single port, so two ports need two entries. Pick one shape per host: if the same host appears both bare and with a port, the server doesn't start.